Couriers using a bike-delivery app ask about conditions before a shift, and the answer should come from the app's `get_weather` tool. The app runs on Claude Sonnet 5.5, which returns a 400 error when a request forces a tool call.

The Claude Messages API approach is to keep `tool_choice` at `auto`, where Claude determines whether to call a tool, and to request the tool by name in the `user` message. With the Python SDK:

```python
response = client.messages.create(
    model="claude-sonnet-5-5",
    max_tokens=1024,
    tools=tools,
    tool_choice={"type": "auto"},
    messages=[{
        "role": "user",
        "content": "What's the weather like in London? Use the get_weather tool in your response.",
    }],
)
```

Here `tools` holds the `get_weather` definition. A request in the message is not a guarantee: Claude might still answer without calling the tool. The app should look through the response content for a `tool_use` block, the block that carries a call, and handle the case where there is none.